**`ZoomVideoSDKInitParams`: domain, logging and extended parameters**

`ZoomVideoSDKInitParams` is the initialization struct of the Zoom Video SDK for Linux. Its `domain` field is required and takes `"https://zoom.us"`. Logging is governed by the bool `enableLog` and the string `logFilePrefix`. The bool `enableIndirectRawdata` is for indirect raw data access, and `extendParams` points to a `ZoomVideoSDKExtendParams` struct, which includes `speakerTestFilePath`. The excerpt below leaves out the struct's raw data memory mode fields.

```cpp
struct ZoomVideoSDKInitParams {
    const zchar_t* domain;              // Required: "https://zoom.us"
    bool enableLog;                      // Enable logging
    const zchar_t* logFilePrefix;        // Log file prefix
    // ...
    bool enableIndirectRawdata;          // Indirect raw data access
    ZoomVideoSDKExtendParams* extendParams; // Extended parameters
};
```